A seasoned technical consultant wants to go straight to the most advanced exam available and asks where her route to a Claude credential begins. In Anthropic's Claude Certification Program, every path starts with a foundation-level certification and advances to the professional level. Three of the four credentials described on July 23, 2026 carry the Foundations label (Associate, Developer and Architect), and Claude Certified Architect: Professional is the advanced one. She also asks what she will have to show for the effort. Completed certifications are recognized with partner badges, which show demonstrated expertise in a specific product area. Her plan, then, is to earn a foundation-level certification first and move on to the professional level afterward.